Can a principal on Claude Platform on AWS view a message batch's metadata under one IAM action and download its results under another? No: `GET /v1/messages/batches/{id}/results` and `GET /v1/messages/batches/{id}` map to the same action. That shared action is matched by the `Get*` wildcard found in the managed policies `AnthropicReadOnlyAccess`, `AnthropicInferenceAccess` and `AnthropicLimitedAccess`. Its name, in the `aws-external-anthropic` namespace, is `GetBatchInference`.